**I assume the Clinical Trial Forecast copy editor sends back the edited text plus a list of the changes it made?**

It returns no change list. The copy-editing prompt (`copyedit_section.md`) of Anthropic's Clinical Trial Forecast skill asks Claude for a single output, named `section_markdown`, which is the edited report part in markdown. The instruction reads:

```text
Return `section_markdown` only (markdown, starting with the same heading as the input).
```

The edited part must therefore open with the very heading that the input part had. The prompt supplies that input after the instruction, through the `{{title}}` placeholder for the part title and the `{{section}}` placeholder for the text.